Claude Opus 5.6 is the current model in Anthropic's Opus line and the default model on the Claude API. It succeeds Claude Opus 5.5 without a price change: $4 per million input tokens (MTok), $20 per MTok of output, and $0.20 per MTok for prompt-cache reads. The context window holds 1M tokens, and a response can reach 128K output tokens. Thinking is always on for Claude Opus 5.6, and its effort setting defaults to `medium`.